**One tool result in an MCP sampling message. Array required?**

No array is needed at the message level. In Model Context Protocol sampling (server-requested LLM generation through the client), a user message returning a single tool result can set `content` to one block:

```json
{
  "role": "user",
  "content": {
    "type": "tool_result",
    "toolUseId": "call_123",
    "content": [{ "type": "text", "text": "Result data" }]
  }
}
```

There are two `content` fields here. The outer one is the lone `tool_result` object, and the inner one is an array holding the text the tool produced. `toolUseId` identifies the tool use being answered.

Sampling is deprecated as of protocol version `2026-07-28`, so new implementations SHOULD NOT adopt it, and existing ones SHOULD migrate to direct LLM provider API integration.